# How to give a plugin eval run the tools it needs

Runs of `claude plugin eval` (Claude Code v2.1.269 or later) start with restricted tools. Work through these steps when tool calls are denied, MCP tools are absent or Bash won't run.

**1. Grant built-in tools.** The read-only set is available without a grant, and any built-in tool beyond it is denied until you allow it. For a plugin that runs shell commands and writes files:

```bash
claude plugin eval . --allow-tools Bash Write
```

**2. Supply the MCP tools.** Your personal MCP servers don't load in a run. The plugin's own MCP tools are served by mocks by default. A mock is a `<tool>.md` file under `mocks/<server>/` whose body is the tool result. If one of the plugin's MCP tools is missing, add its mock file. As an alternative to mocks, you can grant the plugin's real servers.

**3. Check the machine.** Mocked cases fail wherever a `managed-mcp.json` file is present. Run such a suite on a machine that doesn't have that file.

**4. If Bash is granted but still refused, read the whole error.** The progress line printed for each run truncates it. The complete text is in the `NOTES` column of the summary table, or in the run's `error` field when you use `--json`:

```bash
claude plugin eval . --allow-tools Bash Write --json
```

The full text separates two problems. An error that names a managed setting means that shell grants are being refused on a managed machine. An error that names no managed setting is the case in which shell grants need a sandbox.

Every re-run makes real model calls, which count against your plan's usage or your API bill.